Kofi publishes a third-party Claude Code plugin for database migrations. Reading the code of the built-in plugins, he sees them recording usage events and wonders whether his plugin can use the same channel.

It cannot. The channel belongs to the built-in `telemetry` mod, a plugin that ships inside Claude Code with its behaviour in a hooks module. The mod hooks the two events of `$.telemetry`, which are `log` and `mark`, and where the engine has no such noun (a named member of `$`) it adds one in the `engine.create` fold. This lets a built-in or official plugin record an event as a first-party analytics row, and the rows are sent in batches. Rows and marks from other installed plugins, like Kofi's, are refused. Wherever Claude Code's analytics are off, the mod sends nothing.